Covered Models on Claude Platform require data retention, which raises a question for organizations running under Legacy zero data retention (Legacy ZDR). Such an organization can run the supported ones under Legacy ZDR if it holds the data retention exemption, which the application for Enterprise Frontier Safeguards (EFS, a beta program) also covers. Having Legacy ZDR beforehand is the precondition: receiving the exemption will not enable it.